**Q: We're building a Windows app on the Zoom Meeting SDK and would like to know when AI Companion gets switched on. Does the Zoom plugin's meeting listener have a hook for that, and what else is in there?**

It has one. The `MeetingServiceEventListener` template in the partner-built Zoom plugin's Windows Meeting SDK reference, in Anthropic's knowledge-work-plugins repository, implements `onAICompanionActiveChangeNotice(bool isActive)`, which reports whether AI Companion was activated or deactivated. Apart from `onMeetingStatusChanged`, three other methods are included: `onMeetingStatisticsWarningNotification(StatisticsWarningType type)` logs the warning type, `onMeetingParameterNotification(const MeetingParameter* param)` logs a message only after checking that `param` is not null, and `onSuspendParticipantsActivities()` prints "Participants activities suspended".

```cpp
void MeetingServiceEventListener::onAICompanionActiveChangeNotice(bool isActive) {
    std::cout << "AI Companion " << (isActive ? "activated" : "deactivated") << std::endl;
}
```